**Our API key lives in a separate workspace. Does the Managed Agents trace URL with `default` in it still apply to us?**

You need to change that segment. A Claude Managed Agents session's trace is at `https://platform.claude.com/workspaces/default/agents/sessions/<session ID>`, and `default` is correct when the API key belongs to the Default workspace. For a key in any other workspace, put that workspace's ID in its place. In Go, the session ID is `session.ID` on the object that `client.Beta.Sessions.New` returns:

```go
workspace := "default" // use your workspace ID if the key is not in the Default workspace
fmt.Printf("Trace: https://platform.claude.com/workspaces/%s/agents/sessions/%s\n", workspace, session.ID)
```